**Lockout risk from a forgotten address**

An office or server whose address nobody wrote down can lose access once requests are restricted by origin. That is the main caution attached to this optional safeguard for Claude Managed Agents (beta) deployments. It suits organizations on the first-party Claude API whose traffic leaves from public IP addresses that are fixed and under their own control. The feature is the organization's IP allowlist, and setting it up takes an organization admin.